An architect's saved Claude conversations vanished from Word after an Office update on her Windows PC. Priyanka, the firm's IT administrator, has backed up the storage folders, identified the earlier one, and wonders whether to paste it over the current one.

The Claude for M365 restore renames the current store instead of overwriting it, so the swap can be undone. With every Office app closed and no existing `.bak` names in the in-use `Default\IndexedDB` folder, Priyanka adds `.bak` to whichever of these folders is there:

```
https_pivot.claude.ai_0.indexeddb.leveldb
https_pivot.claude.ai_0.indexeddb.blob
https_pivot.claude.ai_0
```

She confirms that each rename worked before copying anything. If one fails, she removes `.bak` from the folders she just renamed and stops. Once all renames succeed, she copies the earlier store's `.leveldb` and `.blob` folders in under their original names.